**Why other windows disappear while Claude works**

Other windows vanish during a computer use task in Claude Desktop because Claude hides them to limit its interaction to the app you approved. This hiding happens when computer use is not running in the background. At the end of the task the windows come back, unless the user has switched off the setting that controls this. Look for it in Settings, in the **Computer use** section, under the name **Unhide apps when Claude finishes**.